A nonprofit's treasurer is asked to sign off on linking the organization's financial account to Claude. She assumes that anything offered in Anthropic's own marketplace has been verified by Anthropic and will keep behaving the same way.

The Claude marketplace page for the Mercury plugin corrects that assumption. Its advice is: "Only use plugins from developers you trust." The reason given is that Anthropic does not control which tools developers make available. Anthropic also cannot verify that those tools will work as intended, or that they won't change.

For the treasurer, the decision therefore turns on whether she trusts the plugin's developer. The tools shown on the Mercury page, such as `getAccounts` and `requestSendMoney`, are ones that the developer makes available, and Anthropic gives no assurance that they will stay as they are.